An infrastructure engineer hosts Claude Code sessions on her company's own machines and starts them with workspace trust switched off. She is planning an update window and wants to know whether anything has to be prepared first.

It does. She operates the self-hosted runner with this flag:

```
--trust-workspace false
```

Claude Code 2.1.339 (December 7, 2026) made a breaking change to that option. Before updating, admins should put what sessions need into the host's `settings.json`:

- the allow rules
- the folders, written as full paths
- the sandbox hosts
- the model

The order matters, because the preparation belongs before the update and not after it. She should list what her sessions depend on in those four categories, write it into `settings.json` on the host with full paths for every folder, and only then move the runner to 2.1.339.